Ten pieces of information describe each Workspace listed by the Anthropic Terraform provider's `anthropic_workspaces` data source. Identity comes from `id` and `name`, timing from `created_at` and `archived_at`, and encryption from `compartment_id` and `external_key_id`. The remaining four are `data_residency`, `display_color`, `tags` and `user_profile_id`. These attributes can be read but not set through the data source, and they appear on each entry of its `items` list.